**Q: How do I start a new background task from Claude Code's agent view, and which model and permissions will it get?**

Open agent view with `claude agents`, type a prompt describing the task into the input at the bottom, and press `Enter`. This is called dispatching. Claude Code starts a new background session on that task and adds a row for it, which tells you whether the session is working, waiting on you, or done.

The model comes from the agent view header: whatever model is shown there is what the new session uses. The starting permission mode isn't fixed, because it depends on how you opened agent view. Agent view is in research preview, so the interface and shortcuts may change.